**Q: I've built tool-using bots before and had to write the code that runs each tool and feeds results back. With the Claude Agent SDK, how much of that plumbing is still on me?**

The SDK takes it over. Orchestration, tool execution, context management and retries are all handled by the Claude Agent SDK, in Python and in TypeScript. Your program calls `query` and reads the stream of messages that comes out. This is the distinguishing trait of the Agent SDK: Claude runs the tools itself rather than asking you to implement them. If you ask it to fix crash bugs in `utils.py` with `Read` and `Glob` pre-approved and edits auto-approved, it reads and edits the file with no tool code written by you.